An agent in Claude Managed Agents (beta) declares its Model Context Protocol (MCP) servers by name and URL, with no authentication tokens. The credentials arrive later, when a session starts, which keeps secrets out of the reusable agent definition. You register them once in a collection called a vault and pass that vault's ID at session creation. The parameter that carries the IDs is `vault_ids`; Go calls it `VaultIDs`, C# `VaultIds`, PHP `vaultIDs`, and Java `vaultIds`.